**Reading through every page of a memory store on Amazon Bedrock**

Walking a whole memory store takes a loop. The first List Memories call (Claude API beta, Amazon Bedrock) carries no pagination value. Its response includes a string such as this:

```json
"next_page": "page_MjAyNS0wNS0xNFQwMDowMDowMFo="
```

Send that string back in the following request, and repeat until a response gives `null` in its place, which marks the end of the results. The query parameter that accepts the string is `page`.